Pausing stops a Claude Managed Agents agent that risk detection has flagged, so that an administrator can apply the fix afterward. A pause halts all of the agent's running sessions and blocks new sessions. It also ends the sandboxes of all the agent's sessions, whether or not they were running. Resuming the agent later doesn't bring those sandboxes back.